**Editor's markup: four corrections to an internal wiki page on Claude reporting**

> Draft: "Any key from the Claude Console can call the Usage and Cost API."

Scope decides this. A key limited to a single workspace doesn't work, and that includes workspace keys. A personal or service account key is accepted if it is scoped to the organization, and it brings the permissions of the user or service account behind it.

> Draft: "The Usage and Cost API and the Claude Enterprise Analytics API's cost and usage endpoints are interchangeable."

They share the legacy label but not their audience. The Usage and Cost API is for Claude Console (Claude Platform) organizations and takes an Admin API key or another Admin API credential. The Claude Enterprise Analytics API's cost and usage endpoints are for Claude Enterprise (claude.ai) organizations and take an Analytics API key. Neither is available to the other product.

> Draft: "Enterprise admins should generate an Admin API key on the parent organization."

No such key exists. A Claude Enterprise parent organization doesn't appear in Claude Console and carries no Admin API keys, which leaves the Analytics API key as its only route to this data. Add a note on Centralized Management: a parent-level API key with the `read:analytics` scope can also report across child organizations at once, through the beta Usage and Cost Analytics API.

> Draft: "Every Claude customer has the Admin API."

Organizations on the claude.ai Team plan don't, and an individual Claude Console account can't create an Admin API key. A company with a Claude Console organization can use the Admin API with that organization.